**Data export before deleting a Claude account**

Data export is the step Anthropic recommends to users who want to keep their data when leaving a consumer Claude plan such as Free, Pro or Max. The export should happen before the account is deleted. Timing matters because deleting the account is permanent and ends the user's access to saved chats, so the recommended order is to export first and click "Delete Account" second.